A release manager has drafted rules for which changes software may approve. Before those rules have real effect, he wants to see whether the automated decisions agree with what his reviewers would have decided.

Anthropic recommends starting Claude Approvals, the beta approval agent in Claude Ship, in observe mode. In that mode Claude Approvals posts its decision but approves nothing, so he can set each posted decision beside his reviewers' call on the same pull request.

When the decisions match the reviewers', three steps follow. The team enforces the policy, requires the check in GitHub, and adds more repos.

Observe mode isn't always free. A policy that uses Claude's review starts billed Code Reviews while it is only observing.